**Architecture of Zoom's CRM-Sample, as Read by the Zoom Plugin**

The Zoom plugin is a partner-built Claude plugin for planning, building and debugging Zoom integrations, kept in the anthropics/knowledge-work-plugins repository on GitHub. Its phone skill contains a reference file, `crm-sample-validation.md`, that examines Zoom's sample CRM (customer relationship management) application at https://github.com/zoom/CRM-Sample. The review has two purposes: to identify patterns worth adopting and to record drift issues, the places where the sample contradicts itself or lags behind Zoom's documentation.

Four architecture patterns are adopted from the sample, two on the client and two on the server. On the client, Smart Embed is placed in a dedicated iframe sidebar component, and an event listener picks up the message events that Smart Embed emits. On the server, OAuth tokens are handled server-only through `next-auth` callbacks, and API routes read the session token and then call the Zoom Phone APIs.

These patterns line up with the five-step lifecycle that the reference extracts from the same application. The user first authenticates with Zoom OAuth. In the second step the server stores the access and refresh token session state, which corresponds to the server-only token handling. The UI then renders the Smart Embed iframe, the sidebar component. In the fourth step the UI sends a click-to-call command and listens for events, which is where the client-side listener comes in. The lifecycle ends with the backend fetching call history and contact data for the CRM views, work that fits the API route pattern of reading the session token before calling the Phone APIs.